List RBAC Groups (`GET /v1/organizations/rbac_groups`), a beta organization endpoint of the Claude API for Claude Enterprise organizations only, answers with an object that has three top-level fields. `data` is an array of `BetaRBACGroup` objects, `has_more` is a boolean, and `next_page` is either a string or null. An example, with the group shortened to two of its fields:

```json
{
  "data": [
    { "id": "rbac_group_012rppKaSVsmTo6NqRDXQXNF", "name": "Engineering" }
  ],
  "has_more": false,
  "next_page": "eyJjdXJzb3IiOiAicmJhY19ncm91cF8wMSJ9"
}
```